Passwords and sign-in tokens are never directly seen by Anthropic's proactive agent, because its credential handling follows the design used for Claude Managed Agents. The agent also draws on Anthropic's framework for trustworthy agents, the same framework that guides agents such as Claude Code and Claude in Chrome. Anthropic lists both points among the safety foundations of Claude Duet.